# Design note: what to archive before closing a Claude Enterprise organization

**Context.** The organization is moving to Claude Desktop on 3P, in which the desktop app runs inference through a third-party provider. Per-user imports leave some records behind, so those need separate handling.

**File contents.** Users' own exports contain no file contents. Imported chats keep the messages that mention a file but not the file, and project knowledge files must be added back by hand from the originals. The organization export is the one export that does include file contents. Only the Primary Owner can run it, even though either an Owner or the Primary Owner satisfies the general role requirement for the migration. It leaves out Word, Excel, PowerPoint, and PDF files that Claude created. Keep it as an archive.

**Audit logs.** These don't move to Claude Desktop on 3P. An Owner or Primary Owner can export the past 180 days before the organization is closed. Organizations that use customer-managed encryption keys go through the Compliance API instead.

**Retention.** No export includes content that a user deleted or that retention settings removed. The retention period should therefore be checked before the migration timeline is fixed.

**Open risk.** The Primary Owner doesn't see the personal "Export data" button. The pilot should test how that person's own history will move.

**Other prerequisites.** The migration also needs an admin for the cloud account, project, or subscription that runs inference, and a settings channel: the Enterprise Admin Console, an MDM profile, or a bootstrap server.